**REST habit tells me `PUT` or `PATCH` for edits. Which one do Managed Agents vaults take?**

Neither is the method for it. Claude Managed Agents sends updates as `POST` to the resource's own path, both for a vault and for a credential (a single secret stored in a vault):

```
POST /v1/vaults/{vault_id}                               UpdateVault
POST /v1/vaults/{vault_id}/credentials/{credential_id}   UpdateCredential
```

Watch the path, because `POST` also creates: without the trailing ID, `POST /v1/vaults` makes a new vault and `POST /v1/vaults/{vault_id}/credentials` makes a new credential. The Python and TypeScript SDK methods are `client.beta.vaults.update` and `client.beta.vaults.credentials.update`. Over raw HTTP, include the beta header `anthropic-beta: managed-agents-2026-04-01`.